An engineering manager wants a fresh package of access for Claude to use with her mobile team in Slack, and she asks whether making it will hand out any permissions straight away. It will not. In Claude Tag such a package is a Bundle, which can hold Plugins, GitHub repositories, credentials and domains. Anthropic's beta Organization API makes one with Create Bundle:

```
POST /v1/organizations/claude_tag/bundles
```

The new Bundle grants nothing and is not attached to anything. Contents come later through other calls, such as Update Bundle Plugins and Update Bundle Repositories. There is also a ceiling to plan around: when the organization already has 400 or more Bundles, the create request returns 400.